**Background compaction on Claude Platform on AWS**

Background compaction produces a conversation summary while the conversation keeps running. Claude Platform on AWS offers it in beta through the Messages API, with `compact-2026-09-04` as the required beta header, for these models:

- Claude Fable 5.2, Fable 5.1, Fable 5
- Claude Opus 5.6, Opus 5.5, Opus 5, Opus 4.8, Opus 4.7, Opus 4.6
- Claude Sonnet 5.6, Sonnet 5.5, Sonnet 5, Sonnet 4.6
- Claude Haiku 5.5

No Claude Mythos models are listed for this platform.